# The `analyze_scatac` pipeline

Single-cell ATAC-seq produces a peak-cell matrix that records chromatin accessibility at each peak in each cell. PeakVI is a deep generative model that treats accessibility as binary, with a peak either open or closed. The PeakVI reference of the scvi-tools skill, in Anthropic's bio-research plugin, wraps a full analysis in one function:

```python
def analyze_scatac(
    adata,
    batch_key=None,
    n_top_peaks=50000,
    n_latent=20,
    resolution=0.5
):
```

Its input is a raw peak-cell matrix held in an AnnData object, and its output is a tuple of the processed AnnData and the trained PeakVI model.

Preprocessing comes first. The function calls `sc.pp.calculate_qc_metrics`, retains cells whose `n_genes_by_counts` (peaks per cell, in ATAC data) is above 500, and drops peaks found in fewer than 10 cells through `sc.pp.filter_genes(adata, min_cells=10)`. Values are then binarized with `(adata.X > 0).astype(np.float32)`. Peak selection is conditional: the matrix is cut to the `n_top_peaks` most accessible peaks only when it holds more peaks than that number.

Modelling and clustering follow:

```python
scvi.model.PEAKVI.setup_anndata(adata, batch_key=batch_key)
model = scvi.model.PEAKVI(adata, n_latent=n_latent)
model.train(max_epochs=200, early_stopping=True)

adata.obsm["X_PeakVI"] = model.get_latent_representation()

sc.pp.neighbors(adata, use_rep="X_PeakVI")
sc.tl.umap(adata)
sc.tl.leiden(adata, resolution=resolution)
```

Training is capped at 200 epochs with early stopping turned on. The neighbor graph is built from the latent representation stored under `X_PeakVI`, and the UMAP embedding and Leiden clusters are computed after it.

The default of 50000 peaks matches the advice in the reference's troubleshooting table, which attributes slow training to too many peaks and recommends subsetting to the top 50k. That table traces memory errors to a large peak matrix, and its remedy has two parts: use sparse format and reduce the number of peaks.